**Asking Claude for the link to a channel's settings**

You don't have to scroll back to an earlier Claude reply to open a Slack channel's Claude Tag settings. Claude can hand you the link on request: post `@Claude !configure` in the channel, and its response points to the Configure page for that channel. This is a second way in, next to the **Configure** link that sits in the footer of any Claude reply there, and both lead to one page.